**If the key control is disabled, the `cmek` object holds nothing but its type, right?**

It still includes `retired_keys`. The Claude API's beta Get Google-Managed Data Controls endpoint (header `google-managed-data-controls-2026-09-01`), covering Claude on Google Cloud's Agent Platform, can return a 200 response containing this:

```json
"cmek": {
  "retired_keys": [
    {
      "expires_at": "2026-09-29T09:14:03Z",
      "external_key_id": "ekey_01SDCCSbTxrXDpWc1phhtcfK",
      "region": "us"
    }
  ],
  "type": "disabled"
},
"storage": {
  "retired_buckets": [],
  "type": "disabled"
}
```

Here the customer-managed encryption key control is off, yet it lists a key the `us` region retired, with `expires_at`, an `ekey_...` `external_key_id` and `region`. The disabled customer-owned `storage` control likewise has a `retired_buckets` array, which can be empty, as it is above.